**How `$.ui.ask` resolves and rejects**

`$.ui.ask`, the Claude Code mods API method that puts a question and labels to the user, does not always return one of those labels. If the user types an answer, it resolves to the typed text. In a `claude -p` run, or when the user dismisses the question, it rejects. A hook that starts from a refusal and continues only on an exact match with its approval label refuses in all these cases, except when the typed text equals that label.

```javascript
if (answer !== 'Run it') return { deny: 'The user declined this command.' }
```